**What are the create, list, read and delete routes for external key configs in the Claude API?**

All four sit under `/v1/organizations/external_keys` in the Organization endpoints:

```
POST   /v1/organizations/external_keys
GET    /v1/organizations/external_keys
GET    /v1/organizations/external_keys/{external_key_id}
DELETE /v1/organizations/external_keys/{external_key_id}
```

The `POST` on the collection, Create External Key, creates an external key config owned by the caller's organization. A `GET` on the same path lists the external key configs in that organization. Adding `{external_key_id}` to the path targets one config: `GET` retrieves it by ID, and `DELETE` deletes it.